Rania Hosseini runs marketing for a small furniture shop and advertises on search engines, social networks and an online marketplace. Each week she opens half a dozen dashboards and wishes she could handle all of them in a single conversation.

Windsor.ai for Paid Media, a plugin listed in the Claude marketplace on claude.com, is built for that. It lets a user create, manage and report on ad campaigns from one chat. The platforms it covers are Google Ads, Meta Ads (Facebook and Instagram), TikTok Ads, LinkedIn Ads, Microsoft Ads (Bing) and Amazon Ads, so it spans both PPC (pay-per-click) and paid social advertising. Rania would add it through the listing's "Add to Claude" button, then ask about her campaigns across those six platforms in the same place.